A research assistant built on Claude Sonnet 5.6 or Claude Opus 5.6 can't fill the thinking period with summary text, because the Claude API sends those summaries after the reasoning ends. The choice of replacement depends on what the screen should communicate. If it should show the amount of reasoning done so far, the fit is the streamed estimated token count, which is in beta. If it should show the work in hand, the fit is thinking titles, requested in place of summaries with `display: "titles"`.